A job queue behind a Go subtitle-translation pipeline already re-runs failed tasks, so the client's own repeat attempts multiply the calls to the Claude API. One final summary step runs outside the queue and should try harder.

In the Anthropic Go SDK, `option.WithMaxRetries()` controls the number of retries, which defaults to 2. Passed to `anthropic.NewClient`, it sets the default for all requests, and `0` disables retries. Passed after the params of a single call, it overrides the client's setting for that request.

```go
client := anthropic.NewClient(
	option.WithMaxRetries(0), // the queue handles retries
)

message, err := client.Messages.New(
	context.TODO(),
	anthropic.MessageNewParams{
		MaxTokens: 1024,
		Messages: []anthropic.MessageParam{
			anthropic.NewUserMessage(anthropic.NewTextBlock("Summarize the episode.")),
		},
		Model: anthropic.ModelClaudeOpus5_6,
	},
	option.WithMaxRetries(5),
)
```

The summary call gets up to five retries, and queued calls get none.